Adobe for Creativity, a plugin in the Claude marketplace that gathers Adobe Creative Cloud tools, can resize videos and can create social variations of a post. Its listing pairs each use with an example prompt. For resizing, the prompt is "Resize this video for YouTube shorts." For variations, it is "Create social variations of this post for Instagram, LinkedIn, and TikTok."